Anthropic's compaction-trigger test on Claude Haiku 5.5, run October 21, 2026, compared four settings for when a Messages API conversation gets summarized. Its requests used no tools, adaptive thinking, the model's default effort of `medium`, the 5-minute cache, automatic caching, and a cache breakpoint on a 5,000-token system prompt. Assistant turns were a single word, apart from replies holding a compaction block, which were sent back whole. Each setting ran three sessions, and costs within a setting agreed to within 4%.